**Q: I've been telling colleagues that a CSV-only run of cash-flow-snapshot always gets a flat ±30% band. Have I got that right?**

No, the ±30% default depends on how many payments are on record. In Anthropic's Small Business plugin, the cash-flow-snapshot skill applies that default variance band when a customer has fewer than 3 payments, and in that case it uses the population mean as the point estimate.

When CSV data has sufficient history, meaning at least 3 payments per income source, the skill computes the band from the actual payment variance. Its instruction to Claude for that case is explicit: "do not assume ±30%."